A restaurant-booking agent tells the diner "Let me look for a table for six," then starts calling its availability lookup. The connection dies with only half of the lookup's arguments received, and the developer wonders whether those fragments can be handed back to be completed.

They cannot. A message from the Claude Messages API can hold several content blocks of types `text`, `tool_use` and `thinking`. When a stream is interrupted inside a `tool_use` block or a `thinking` block, that block can't be partially recovered. Streaming can resume from the most recent `text` block, which here is the sentence about the table.

The agent drops the fragment and builds its continuation from that text: in a new assistant message for Claude 4.5 and earlier, or in a user message asking to continue for Claude 4.6 and later. With strict tools or structured outputs, it discards everything and re-sends the request.